Refusals and fallback is the Claude Platform topic that covers classifier refusals, meaning refusals that come from a classifier. It has two parts: handling the refusal, and retrying the request on another Claude model. Anthropic lists it among the resources for developers who build with Claude Fable 5.1, so it is the place to start when an application on that model needs a plan for such refusals.